**First time adding a model entry for a newer model in self-hosted Claude Managed Agents. Which fields tend to bite people?**

Pay attention to two. The first is `effort_default`. Set it whenever you add a model entry, since a model without it can inherit an earlier model's default effort level.

The second is `system_message_supported`. For a model newer than the server's release, `system.message` events are off by default, whichever inference provider the server uses. Read about that setting in the model entries reference before you turn the events on.

So one is a field to fill in every time, and the other is a field to review before enabling those events. Either change is a settings change, so restart your servers afterward.